A warehouse operations analyst named Tomasz asks a model a question with several dependent steps: given three delivery schedules and a stock count, when does an item run out? The reply arrives instantly, sounds certain, and is wrong.

This is a known failure mode. When a model is given a multi-step question and answers immediately, it can confidently get it wrong. Claude's extended thinking feature is meant to avoid that. It gives Claude room to work through a problem before responding: Claude generates internal reasoning tokens, a chain of thought, and delivers the answer only afterward. For Tomasz's stock question, which is multi-step logic, that is the right tool. On Claude Opus 5, thinking is adaptive and on by default. For simple extraction or classification he should skip it, since there it adds latency and cost without better results.